**One customer ID, two places in a Managed Agents grant**

A string such as `iss_abcdefghijklmnopqrstuv` shows up both as the last part of a URL and as a standalone value in the JWT that Anthropic signs for a Claude Managed Agents agent. The ID is opaque, so treat it as a label only. The full URL, for example `https://identity.anthropic.com/issuers/iss_abcdefghijklmnopqrstuv`, is the customer's issuer URL and sits in the `iss` claim. The bare ID sits in `tenant`. Anthropic fills in both claims of the workload authorization grant, a beta feature that requires an access request.